**Why the pull request is the checkpoint in the Sentry autofix quickstart**

The Sentry autofix quickstart (`managed-agents/sentry-autofix` in the anthropics/claude-quickstarts GitHub repository) starts a Claude Managed Agents session for a new Sentry issue, and the session fixes the bug in a sandboxed clone of your repository. Nobody watches a session that a webhook started at 3am, so the agent's shell runs without per-command approval. Human review happens at the pull request.

That design has to account for prompt injection. The sandbox reads error text, and anyone who can send your service a request can write that text. Four things bound what an injected instruction could do: a ruleset on the base branch, a host server that opens the pull request itself, credentials kept outside the sandbox, and no route out of the environment.

The ruleset is needed because the sandbox can push. Without it, `git push origin HEAD:main` would skip your review, and Sentry would resolve the issue on the next release. At startup the server therefore checks that an active GitHub ruleset requires a pull request for `GITHUB_BASE_BRANCH`, and it exits if none does. A classic branch protection rule is not accepted, because it exempts repository admins by default and your token is usually an admin's.

Credentials reach their services through proxies. A git proxy injects the GitHub token, and the MCP proxy injects the Sentry tokens. Code in the session can use both and read neither.

Network access is narrow as well. The environment denies egress except to GitHub, package registries and the Sentry MCP server, and the web tools are off. Among Sentry's tools, only those that read are enabled, plus Seer, Sentry's root cause analysis, so the agent can't resolve or reassign issues itself.